A language tutor built her booking app in WeWeb, a no-code editor, and now wants to add logic in several places: across the whole app, on one page, and on a single element. She also has a setting she would like to keep as an environment variable. The WeWeb plugin in the Claude marketplace, which is for building WeWeb projects using Claude, has tools named for each of these. Besides its four backend workflow tools, it lists createAppWorkflow, createPageWorkflow, createElementWorkflow and createFunctionWorkflow for creating workflows. The first three names match her app, page and element cases, and the fourth is for function workflows. For the setting, the plugin lists createEnvVariable, which creates environment variables. The listing is at claude.com/marketplace/plugins/weweb, with an "Add to Claude" button.